A portrait photographer in a small town receives a request for drone footage, which she doesn't offer. Ignoring the email feels easiest.

Anthropic's Small Business plugin takes the opposite view in its speed-to-lead skill, which has Claude draft replies to inbound leads. For an Out-of-scope lead, meaning work the business doesn't do, the skill calls for an honest reply that says so, plus a referral. In its worked example, the owner explains that he isn't certified for commercial kitchen refrigeration and names another company and a contact to ask for.

The skill argues that the reply takes thirty seconds, that in a small market the referral comes back, and that the alternative is a review complaining nobody answered. If the photographer knows nobody to recommend, a reply is still due. According to the skill, "Not something we do, sorry — didn't want to leave you hanging" beats silence.